A paralegal notices that her chats land on different models. A request to reformat a list of dates ran on a small model, a tangled contract comparison ran on a large one, and a chat she opened with "Good morning" started on Sonnet 5.5. She wonders whether something is broken.

This is the expected pattern for Auto, the model router in unified Claude, which is in beta for Enterprise plan organizations. Choosing among Haiku 5.5, Sonnet 5.5, and Opus 5.5, it tends to send simpler tasks to smaller models and more complex tasks to larger ones. When the first message holds no task yet, as with a greeting, the chat usually starts on Sonnet 5.5. When Auto can't match a task, it uses the member's default model. Putting the actual request in her opening message gives Auto a task to judge.